**Follow-up prompts in Cowork for more documents**

Follow-up prompts in a Cowork session let Claude generate additional documents from your templates, reusing the same vendor details. These can be NDAs (non-disclosure agreements), SOWs (statements of work) or other vendor documents. After Claude has created an MSA (Master Service Agreement), a follow-up might read:

> "Also generate an NDA from our template at ~/Documents/Templates/NDA-Template.docx and save it in the same folder as the MSA."